**Q: If the backup model breaks after it has started working, do I get the original refusal back or an error?**

You get the error. With server-side fallback, the beta feature in which the Claude API retries a refused request on another model, a server error that occurs once the fallback model's attempt has begun is returned the same way as on a direct request. Keep your normal server error handling on requests that set `fallbacks`.

Rate limiting and overload work differently. A fallback model's 429 or 529 error is not returned. In that situation the response is the previous model's refusal, and `stop_details.recommended_model` names the rate-limited or overloaded model.